Ten claims in a grant report each need their own check, and the summary can only be written once every check is done. Amara, who manages research funding, had been running the checks one after another and then pasting the results together by hand.

Claude Code dynamic workflows fit this job. Claude writes a JavaScript script that spawns subagents, and one of its primitives handles exactly this shape:

```javascript
parallel([...])
```

`parallel` runs a batch of agents concurrently and acts as a barrier, meaning the script waits for all of them to finish before it continues. With Amara's ten checkers in one batch, the summary step starts only after the last one returns. The runtime keeps up to 16 agents running at once (fewer on machines with limited CPU cores) and queues any extra work until a slot frees up.